# Annotated response: what arrives after a deferred web fetch

The JSON below is the second of two Claude API responses. In the first, Claude called the `web_fetch` server tool directly alongside a client tool, so the API held the fetch back until the application sent its `tool_result` blocks.

```json
{
  "stop_reason": "end_turn",
  "content": [
    {
      "type": "web_fetch_tool_result",
      "tool_use_id": "srvtoolu_01HxbWnMRmbWyMfUtJKC45rA",
      "content": {
        "type": "web_fetch_result",
        "url": "https://example.com/article",
        "content": {
          "type": "document",
          "source": {
            "type": "text",
            "media_type": "text/plain",
            "data": "Full text content of the article..."
          }
        }
      }
    },
    {
      "type": "text",
      "text": "The article argues that... and your machine is running Linux..."
    }
  ]
}
```

**Block order.** The overdue result comes first, and whatever Claude generates afterward follows it.

**`stop_reason`.** The value is fresh for this response. Here it is `end_turn`.

**`tool_use_id`.** The `srvtoolu_` prefix marks a server tool call. The ID points back to a `server_tool_use` block in the previous response, and that block does not appear again here. Calls and results are matched by this ID, never by where they sit.

**Outer `content` object.** Its type is `web_fetch_result`, and it records the `url` along with a nested `document`.

**`source`.** For a fetched text article, the document's `source` has type `text`, the media type `text/plain`, and the article itself in `data`.

**Storage.** Because the call and its result live in separate messages, later requests need both. The `messages` array keeps the first response as an `assistant` message, then the user message of `tool_result` blocks, then this response as another `assistant` message, in that order.